# Design note: adjusting a Claude Code session from the keyboard

Claude Code binds several session settings to shortcuts in interactive mode.

| Setting | macOS | Windows/Linux |
| :- | :- | :- |
| Switch model | `Option+P` | `Alt+P` |
| Toggle fast mode | `Option+O` | `Alt+O` |
| Toggle extended thinking | `Option+T` | `Alt+T` |

Switching models leaves the prompt text in place. The thinking toggle has an exception: thinking stays on for models such as Opus 5.5. Effort moves one level at a time for the current session, using `Shift+Up` and `Shift+Down`, or `Ctrl+X` followed by `=` for higher and `-` for lower.

Terminal setup matters on macOS. The model switcher needs Option configured as Meta, as do `Alt+B`, `Alt+F`, `Alt+D`, and `Alt+Y`. `Option+T` works without that configuration. More broadly, shortcuts may vary by platform and terminal.

Permission modes share a single cycling key. `Shift+Tab` steps through `default` (shown as Manual in the mode indicator) and `acceptEdits`, then `plan`, `bypassPermissions`, and `auto` where available. The key is context-sensitive, and when certain prompts are open it answers them. It approves the plan at the plan approval prompt. At a file permission prompt it closes an open comment field, or, if none is open, picks the option allowing the action for the rest of the session when that option is offered.

When a half-written draft has to make way for other input, `Ctrl+S` stashes it and clears the prompt. Pressing `Ctrl+S` on an empty prompt brings back the text along with its cursor position, pasted content, and input mode, so a `!` shell command resumes in shell mode.